A hobbyist named Wen has a small MCP server that converts audio files and talks to clients over stdio. Having read that the newest protocol revision stops calls by closing a stream, Wen plans to delete the code that handles cancel messages before testing again in the MCP Inspector.

That code should stay. Over the stdio transport, the Inspector cancels an in-flight tool call by sending `notifications/cancelled`, and this holds even when the connection is modern, that is, on the 2026-07-28 revision. The stream-closing signal, where the Inspector closes the request's own SSE response stream, belongs only to modern connections over Streamable HTTP.

In the Inspector, protocol era and transport are independent settings. Switching **Protocol Era** to `modern` in **Server Settings** therefore does not change how a stdio call is cancelled.